Kenji administers Claude for a company with the unified HIPAA configuration applied. His data engineers need Python and Rust packages in the Claude Code cloud sessions they run on a common team setup, plus one company package host.

As an Owner, he edits the shared cloud environment those sessions run in and sets **Network access** to **Limited**. Two fields appear, and he can use either or both. Checking **Allow package managers** allows the npm, Yarn, PyPI, and crates.io registries and a few other hosts, such as Ubuntu's package archives and `raw.githubusercontent.com`. Under this configuration, sessions don't get the whole default allowlist that **Limited** normally offers. Every other host goes in **Allowed domains** by its exact name:

```text
registry.example.com
```

Kenji checks the box, adds that host, and saves the environment. The engineers start new sessions afterward.